The dcf-model skill in Anthropic's financial-services repository closes the Discounting & Valuation part of its discounted cash flow (DCF) sheet with a valuation summary. The sum of present values (PV) of the free cash flows and the PV of terminal value combine into enterprise value, and net debt is subtracted to give equity value. The summary then lists shares outstanding, the implied price per share, the current stock price and the implied upside/(downside) as a percentage.